The developer of a restaurant reservation system needs a waitlist feature that touches the database layer, the server and the host's tablet screen. Her habit is to hand the model one file at a time, then fill in the empty functions that come back.

Claude Opus 5 suits the whole job. It is strongest on difficult coding tasks: multifile features, larger refactors and end-to-end feature work. It completes full tasks instead of leaving stubs or placeholders. To get its best results, she should write the complete task specification up front, covering all three parts of the waitlist, and then leave the model to run.

Small jobs are a different test. Claude Opus 5 also performs well on easier tasks such as single-turn edits, but there the difference from prior models is smaller, so a quick edit shows less of the gain than the waitlist feature does.